During a long design debate in Slack, Tomás wants Claude completely silent in one thread until the team has argued it out. He could ask Claude to respond only when mentioned, but he wants something stronger.

Claude Tag has a `!mute` command for this. Used in a thread, it silences that thread entirely, going further than asking Claude to respond only when mentioned. When the debate ends, Tomás can turn Claude back on in the thread with:

```text
@Claude !unmute
```

An @-mention that carries a request also turns it back on, so a teammate who asks Claude to summarize the decision ends the mute.

The command quiets one thread at a time and does nothing at a channel's top level. To quiet the whole channel, Tomás would set **How Claude participates** to **Only when @-mentioned** instead.